A developer writing a tool definition might assume that only the top-level name and description help Claude find it. The text inside the input schema counts as well: an argument called `file_types` on a `search_files` tool is searchable, and so is any description attached to an argument. All four fields (tool name, tool description, argument name, argument description) fall within the scope of Claude Platform's tool search tool, which Claude 4.5 and later models use to load tools on demand.